**Questions and answers: the `/model` picker and effort levels in Claude Code 2.1.243**

Claude Code 2.1.243 was released on August 25, 2026. These answers cover what it changed about choosing a model and an effort level.

**Can the list in `/model` be customized?**
Yes. The release added a setting named `modelPicker` for curating the picker. It takes a list of models that is both ordered and labeled.

**Do the built-in models disappear when `modelPicker` is used?**
That depends on how it is used. The custom list can be appended to the built-in lineup, or it can replace the lineup.

**We reach models through Bedrock or Vertex. Do our ids work?**
They do. `modelPicker` was added with support for any id spelling, including Vertex and Bedrock ids.

**Is the Sonnet 5 price in the picker a temporary offer?**
As of 2.1.243 it was no longer presented that way. The `/model` picker was updated to show Sonnet 5's $2/$10 per Mtok (million tokens) as its standard list price and not as a limited-time promo. The bundled `claude-api` skill received the same update.

**I set effort to `xhigh` or `max` and got an error. What does it mean?**
One cause is using either level while thinking is turned off. The release improved the error for that case so that it states which level was in use and which setting disabled thinking. It also names the fix:

```
/effort high
```